Ravi keeps the accounts for a veterinary practice in Excel. One block of cells holds monthly revenue for this year next to last year's, and he wants the partners to see at a glance which months were up and which were down.

He selects those cells and uses the `excel-visual` skill from the Zebra BI plugin for Claude. The skill turns the data selected in Excel into a Zebra BI chart or table in IBCS notation. It shows actuals against previous year, plan or forecast, and marks the variances, the gaps between the two sets of figures, in green and red. Ravi compares with the previous year; had he kept a plan or a forecast column, the skill could have shown actuals against that instead.